**Q: Claude Code's sandbox covers PowerShell too, so why am I still getting prompts for PowerShell commands with auto-allow enabled?**

Being sandboxed and being auto-approved are separate things. Claude Code's sandboxing covers the shell commands Claude runs with the Bash, PowerShell, and Monitor tools, along with the programs those commands start. Auto-allow, however, approves most sandboxed *Bash* commands with no prompt. Even with auto-allow on, Claude Code can still ask about or block sandboxed PowerShell commands, and the same holds for some commands run through the Monitor tool. A prompt on a PowerShell command therefore doesn't show that sandboxing is off or that auto-allow is misconfigured.